**Claude Tag's "Your Claude connection expired" message**

"Your Claude connection expired" is a message from Claude in Slack, part of Claude Tag, with a control labeled Reconnect Claude account. Claude Code 2.1.334 (December 1, 2026) improved the case where the link had itself expired: pressing Reconnect Claude account at that point could also get you a private reply containing a new link.